**Q: I'm not a lawyer. My understanding is that the litigation-legal legal-hold skill lets me draft and scope a hold, but stops before sending. Correct?**

Correct. The skill in anthropics/claude-for-legal says drafting and scoping do not require its gate, but issuance does. Before a hold goes to custodians, it tells Claude to read `## Who's using this` in the plugin's `CLAUDE.md`. If the Role there is Non-lawyer, Claude is to ask whether you have reviewed the hold with an attorney and not to send the notice without an explicit yes. The stated reason is that the scope, custodian list and timing create the preservation record the company will be judged on if spoliation is argued later.